An order-lookup bot that must call its tools to answer, and that runs on Claude Sonnet 5 with thinking switched off, should carry a system-prompt line nudging the model toward those tools. This may seem unnecessary, given that Claude Sonnet 5 by default calls tools and loops through self-verification more readily than Claude Sonnet 4.6. The reason for the nudge is the Claude API setting `thinking: {type: "disabled"}`, under which Claude Sonnet 5 is less inclined to reach for a tool or consider a search.